Getting the browser from your sign-in button to Claude takes two lines of Python once `auth.claude.com` has issued a `request_uri` for a pushed authorization request, the back-end POST that keeps the values out of the browser in the Sign in with Claude beta:

```python
query = urlencode({"client_id": CLIENT_ID, "request_uri": par["request_uri"]})
redirect_to = f"{AUTH}/oauth/authorize?{query}"
```

`AUTH` equals `https://auth.claude.com`, `CLIENT_ID` is the app's client ID, and `par` holds what you stored from the push. A 302 to `redirect_to` answers the click. The function that encodes the pair of parameters is `urlencode`, imported from `urllib.parse`.